`text`, `server_tool_use` and `text_editor_code_execution_tool_result` each cover a different part of a code execution response from the Claude API. Code execution is the server-side tool that lets Claude run code and work with files in a sandbox. A `text` block holds Claude's explanation. A `server_tool_use` block shows what Claude is doing. A `text_editor_code_execution_tool_result` block gives the results of file operations. These blocks arrive interleaved, with text and tool blocks mixed in one response.